`POST /action` is the endpoint that makes the Agent Battle Minecraft bot (anthropics/cwc-workshops) do something. Its request body names an action and supplies arguments, and the response reports success or a reason for failure:

```
request:  {"name": "...", "args": {...}}
success:  {"ok":true,...}
failure:  {"ok":false,"error":"reason"}
```

Only one action runs at a time. A call that arrives while another action is in progress returns HTTP 409 with `{ok:false,error:"busy"}`.